# How to mount several files in one Claude Managed Agents session

Claude Managed Agents (beta) lets a session start with many input files. This procedure uses the Python SDK and the Files API.

**1. Name the files well.** Give each file a descriptive name before uploading, so that the agent can identify it. The `mount_path` field, which sets where a file lands in the sandbox, is optional. Java and PHP call it `mountPath`, and C# and Go call it `MountPath`.

**2. Upload each file.** Every upload returns an object whose `id` is the value you mount with:

```python
file = client.files.upload(file=Path("data.csv"))
print(f"File ID: {file.id}")
```

**3. Build the `resources` array.** Add one entry per file, each with `type` set to `"file"` and a `file_id`:

```python
resources = [
    {"type": "file", "file_id": "file_abc123", "mount_path": "/data.csv"},
    {"type": "file", "file_id": "file_def456", "mount_path": "/config.json"},
    {"type": "file", "file_id": "file_ghi789", "mount_path": "/src/main.py"},
]
```

**4. Create the session.** Here `agent` and `environment` already exist:

```python
session = client.beta.sessions.create(
    agent=agent.id,
    environment_id=environment.id,
    resources=resources,
)
```

**5. Check the count.** One session supports at most 500 files, so a larger set does not fit in a single session.

Each mount produces a new `file_id` that refers to the file's instance inside that session. Those session copies are not counted against your Files API storage limits.